An MCP server behind a single load balancer has one trusted hop, and one behind Cloudflare and then an origin load balancer has two. That count must be given exactly for `req.ip` to read the `X-Forwarded-For` header in a way that matches the deployment's topology. For the single load balancer case the call is:

```ts
app.set('trust proxy', 1)
```

With no such call, `req.ip` does not honour the header. The `build-mcp-app` skill in Anthropic's `mcp-server-dev` plugin covers this `trust proxy` setting in `abuse-protection.md`.